Once code is autogenerated, the concern moves away from how quickly a feature can be written and toward quality, meaning sound architecture, bug-free code and code that does what was intended. Under this view, reviewing code turned into the biggest bottleneck for engineering teams. The argument comes from Allis Yao, a co-founder of cubic, speaking in Anthropic's customer case study on that AI-powered code review platform.